An extra $0.70 USD per research task, from $1.50 USD to $2.20 USD, produced a 0.6-point rise whose 95% interval (-0.6 to 1.8) included zero. About 3.2 times the base cost, $4.86 USD, produced 3.3 points, and that interval (1.7 to 4.9) stayed above zero. The scores were 54.5%, 55.0%, and 57.7%. They belong to Claude Fable 5.2 at `low`, `medium`, and `high` effort, which Anthropic ran before its release and scored on the 44 fully graded tasks of DeepResearch Bench II on November 3, 2026.